**Authentication for Remove Workspace From Service Account**

Remove Workspace From Service Account, the endpoint in the Claude API's beta organization API that removes a service account from a workspace, requires an OAuth access token carrying the `org:admin` scope. Such a token comes from one of two places: a workload identity federation (WIF) rule, or this command:

```bash
ant auth login --scope org:admin
```

Admin API keys are not accepted by this endpoint, so `DELETE /v1/organizations/service_accounts/{service_account_id}/workspaces/{workspace_id}` must be sent with the OAuth token.